The /draft-response skill in Anthropic's customer-support plugin lists seven core principles of customer communication. In order, they are "Lead with empathy", "Be direct", "Be honest", "Be specific", "Own it", "Close the loop" and "Match their energy", where the energy in question is the customer's. Being direct is explained as getting to the point because customers are busy, an approach the skill calls bottom-line-up-front.